**Five years, 90 days, and a CA shared across clusters**

Mark a date more than 90 days before the five-year point: by then the CA of a Claude Enterprise MCP tunnel should be replaced if you generated it yourself and its key sits in the deployment. Until then, a further install can share it. Provided that the tunnel shows the CA as active and the setup component hasn't refused it, work from the existing `ca.crt` and `ca.key` files, with no new CA to generate or add. Both rules apply to the certificate option named "Your own CA".